Write-only arguments of the `anthropic_beta_vault_credential` resource, part of the Anthropic Terraform provider, are values that Terraform never stores in state and never shows in plan output. Setting one needs Terraform 1.11 or later. Because the value is not stored, Terraform cannot see when it changes. Each such argument has a `_wo_version` companion, and sending a new value requires changing the companion as well. Here `token_wo` is the write-only argument and `token_wo_version` is its companion:

```terraform
auth = {
  static_bearer = {
    token_wo         = "bearer_exampletoken"
    token_wo_version = 1
    mcp_server_url   = "https://example-server.modelcontextprotocol.io/sse"
  }
}
```